**Q: A colleague is borrowing my laptop next week. If I sign out of Claude for Outlook and she signs in with her own account, my approvals are gone, right?**

They aren't. Claude for Outlook stores three things on the device instead of with your account: the "Always allow mailbox search" switch, any "Always allow" choices you made on approval cards, and the permission mode (the setting with options such as "Ask before edits"). Signing out leaves all three in place.

Your colleague would inherit them when she uses the add-in on that laptop, even with a different Claude account or a different Microsoft 365 account. To prevent that, change the settings yourself before handing over the device.